**Q: Our Claude Code cloud environment has tight network settings. Does the access level decide how GitHub traffic is handled, and does my GitHub token end up on the VM?**

In Anthropic-hosted cloud environments, the answer to both is no. Every GitHub operation goes through a dedicated GitHub proxy, and this is independent of the network access level you chose for the environment. The proxy keeps your real GitHub credentials outside the session's virtual machine (VM).

Self-hosted environments, where sessions run on your organization's own runners, work differently. Those sessions authenticate git operations with credentials that your deployment provides. The options there include credentials minted per session and an opt-in to the same GitHub proxy.